Priya maintains an open-source library and uses Claude in several unattended ways: a Python helper she wrote, a shell one-liner, an automated job on GitHub, and an app from another developer that signs in with her Claude Max subscription. She wants to know which of these her plan's monthly allowance for automation pays for.

All four match what the monthly Agent SDK credit covers, starting June 15, 2026 on eligible Pro, Max, Team, and Enterprise plans:

- Claude Agent SDK usage in her own projects, in Python or TypeScript
- The `claude -p` command, which is Claude Code's non-interactive mode
- The Claude Code GitHub Actions integration
- Third-party apps that authenticate with her Claude subscription through the Agent SDK

The third-party app qualifies only if it authenticates that way. She has to claim the credit once through her Claude account.